**What bucket lookup and setup covers for EFS platforms**

*Question:* New on the team, and I just inherited a ticket titled "EFS bucket lookup and setup." Our company provides Enterprise Frontier Safeguards to its own customers. What does that work actually involve?

*Answer:* Expect three kinds of task. On a platform that offers Anthropic's Enterprise Frontier Safeguards (EFS) to customers, this work includes finding buckets, reusing a linked workspace, and reviewing the setup files.

Find out early who holds each bucket, because later duties depend on it. Your team reviews the Safety Cases when your platform holds a customer's bucket. A customer holding their own bucket reviews their own Safety Cases, and you can't respond to those. If a bucket fails its daily check, Anthropic usually emails your organization, not the customer, so tell the customer who holds it.